**The `tools` array stays complete under tool search**

The `tools` array of a Claude API request must hold the full definition of every tool on every request, including tools marked `defer_loading: true`. That flag governs only what enters Claude's context window. The API needs the deferred definitions on the server for two jobs: running the tool search, and expanding `tool_reference` blocks, which point to discovered tools, into complete definitions. Tool search is available on Claude 4.5 and later models.